**Comparing the Three Tool Groups in the BILL Integration for Claude**

The Claude marketplace listing for BILL names ten tools, the operations that Claude can call once BILL is connected. Their prefixes divide them into three groups of unequal size.

| Prefix | Number of tools | Tool names |
|---|---|---|
| `payables_` | 6 | `payables_find_payment_by_confirmation`, `payables_get_bill`, `payables_get_payment`, `payables_list_bills`, `payables_list_payments`, `payables_list_recurring_bill_templates` |
| `receivables_` | 2 | `receivables_get_invoice`, `receivables_list_invoices` |
| `spend_` | 2 | `spend_list_budgets`, `spend_list_transactions` |

Payables is the largest group, with three times as many tools as either of the others. Its names refer to three kinds of record: bills, payments and recurring bill templates. Bills and payments each have a `get` tool and a `list` tool, while recurring bill templates have a `list` tool only. The group also holds the one tool in the set whose name uses the verb `find`, which is `payables_find_payment_by_confirmation`.

Receivables and spend match in size but differ in how they use their two tools. Both receivables tools name the same record, the invoice: `receivables_get_invoice` uses `get`, and `receivables_list_invoices` uses `list`. The spend group takes the opposite shape, with one verb applied to two different records. Its tools are `spend_list_budgets` and `spend_list_transactions`, and neither has a `get` counterpart among the ten.

Counted by verb instead of by prefix, the ten BILL tools comprise six named `list`, three named `get` and one named `find`.